New associates joining a contracts team need something to consult during their first few weeks: the team's review philosophy, the steps of the workflow, and annotated examples of common issues. Claude can write such a training document on request, for instance with 3-4 annotated examples. The material it draws on is the standards guide that the firm already built for its legal review Project in Claude.